Claude Platform on AWS supports extended thinking in Messages API requests on four models. Claude Opus 4.5 and Claude Haiku 4.5 have available status, while Claude Opus 4.6 and Claude Sonnet 4.6 have deprecated status. Amazon Bedrock (bedrock-runtime) has exactly this support too. Extended thinking means setting `thinking` to `{"type": "enabled"}` with `budget_tokens`, a token budget that Claude reasons against before answering. It is a legacy feature, and Claude 4.7 and later models return a 400 error for requests that use it.